A freelance developer juggles two client projects in separate folders, each with settings that turn on different add-ons for Claude Code. She wants to carry her running session from one folder to the other and have the second project's add-ons come along. Moving the session with `/cd` does this on Claude Code v2.1.246 or later: Claude Code applies the plugins that the new directory's settings enable. Plugins that need an install are the exception and are not applied by the move. The change is part of the move itself, so she does not get the full re-read warning that pauses `/reload-plugins` when a reload would force the whole conversation to be reprocessed without the prompt cache. Any cache cost shows up on the first turn after the change applies.